**We mix Haiku and Sonnet on Bedrock and read the prefix from one environment setting. Would any value break for Haiku 4.5, Haiku 5.5, Sonnet 4.6 or Sonnet 5?**

Only `jp` causes trouble, and only for one model. Claude Sonnet 5 (`anthropic.claude-sonnet-5`) is listed on Amazon Bedrock with the `global`, `us`, `eu` and `au` routing prefixes but without `jp`. The other three take all five (`global`, `us`, `eu`, `jp`, `au`): Claude Sonnet 4.6 (`anthropic.claude-sonnet-4-6`), Claude Haiku 5.5 (`anthropic.claude-haiku-5-5`) and Claude Haiku 4.5 (`anthropic.claude-haiku-4-5-20251001-v1:0`). Join the prefix and base ID with a period, as in `jp.anthropic.claude-haiku-5-5`. Since AWS can add prefixes later, its Anthropic model cards may differ from this list.